First run, first failure: a bakery chain's new script for labeling Claude projects by shop gets `404` on every call, whichever project it names.

One request narrows this down. Using Claude Platform's Admin API for project tags, list the organization's tag keys with the same Admin API key and the same headers as the failing calls. If that also returns `404`, the endpoints aren't available to the request, and one of three causes applies:

- **No beta header.** Project tags are in beta, so `ce-project-tags-2026-10-09` must accompany every request.
- **A parent organization's key.** Switch to an Admin API key from the organization that holds the projects.
- **No access.** The organization doesn't have access to project tags.

Keeping the key and headers identical matters, because the test is about what that particular request can reach.